**The direnv hook pattern for Claude Code**

The direnv pattern consists of two hooks in `~/.claude/settings.json` that run the same command: a `SessionStart` hook with the matcher `startup|resume|clear|fork`, and a `CwdChanged` hook with no matcher. Claude Code runs `CLAUDE_ENV_FILE` as a script preamble before each Bash command.

```json
{
  "hooks": {
    "SessionStart": [
      {
        "matcher": "startup|resume|clear|fork",
        "hooks": [
          {
            "type": "command",
            "command": "direnv export bash > \"$CLAUDE_ENV_FILE\""
          }
        ]
      }
    ],
    "CwdChanged": [
      {
        "hooks": [
          {
            "type": "command",
            "command": "direnv export bash > \"$CLAUDE_ENV_FILE\""
          }
        ]
      }
    ]
  }
}
```

Run `direnv allow` once in each directory that has an `.envrc`, so direnv is permitted to load it. Users of devbox or nix substitute `devbox shellenv` or `devbox global shellenv` for `direnv export bash`.